**Edits that never reach GitHub from a self-hosted runner**

Mara runs her company's Claude Code cloud sessions on its own servers. Developers complain that Claude finishes a fix, but the **Create PR** button on claude.ai/code stays inactive, and sometimes the edits are gone after the session sits idle.

Her setup is a self-hosted environment, in public beta on Team and Enterprise plans. Anthropic-hosted sessions run a `Stop` hook, which fires when Claude finishes responding, to prompt Claude to commit and push. The self-hosted runner doesn't install one.

Mara needs the reference Stop hook script, `stop-hook-nudge.sh`. It nudges Claude once per turn when the project directory has uncommitted changes or unpushed commits. Pushed work survives when an idle session is released, and **Create PR** activates once the branch exists on the remote. She saves the script in `~/.claude/hooks/` on the runner host, makes it executable, and registers it in `~/.claude/settings.json`.